# How to lay out controls in a Claude Code mod

Claude Code fires `ui.render` when it's about to draw a place such as a pane, and your mod's hook returns an element tree: boxes, text, and controls nested inside each other. These steps build a small tree in JavaScript.

**1. Get the elements.** Call `$.ui.resolve(e)` inside the hook. Each element is a function that takes props, and nested elements and strings go in `children`.

**2. Arrange them with `Box`.** This flex container works everywhere and takes layout props such as `flexDirection`, `borderStyle`, `width`, and `overflowX` (v2.1.326 or later).

```javascript
const { Box, Text, Button } = $.ui.resolve(e)
return Box({
  flexDirection: 'row',
  columnGap: 2,
  children: [
    Button({ key: 'more', label: 'Add one', onPress: addOne }),
    Text({ children: ['Count: 0'] }),
  ],
})
```

The terminal shows `[ Add one ]  Count: 0`, and a press runs your `addOne` function. `columnGap` and `padding` also take step names from `'xs'` to `'xl'`, but before v2.1.299 a tree using one doesn't draw.

**3. Make tab-style buttons.** `plain: true` removes the brackets and shows the hotkey, so this draws `1: One`:

```javascript
Button({ key: 'tab-one', label: 'One', hotkey: '1', plain: true, onPress: showTabOne })
```

**4. Collect text.** Destructure `Input` as well. It hands the text to `onSubmit` when the user presses Enter:

```javascript
Input({
  key: 'new-note',
  label: 'Note',
  placeholder: 'Type a note and press Enter',
  value: '',
  submitLabel: 'add',
  onSubmit: addNote,
})
```

Setting `rows` to 2 or more makes the field hold several lines. `Button` works everywhere, while `Input` and the `Select` dropdown work in the terminal, the Desktop app, and VS Code. In a `.tsx` or `.jsx` module, you can write the same tree as JSX once the elements are destructured.